**A check to make before the first Claude Opus 5.6 request on Bedrock**

Amazon Bedrock rejects requests to Claude Opus 5.6 when data retention is turned off and the account isn't confirmed for zero data retention. Confirm that the model's data retention requirement is satisfied before sending any request. The requirement applies because Claude Opus 5.6 is a Covered Model, a category whose members need 30-day retention of data unless the customer qualifies for zero data retention. The same advance check applies to any other Covered Model that you call through Bedrock.